`minimumVersion` is the Claude Code key that keeps background auto-updates and `claude update` from installing a version below the one it holds, and `/config` can set it for you. When you switch the update channel from `"latest"` to `"stable"` in `/config`, Claude Code asks whether to allow a downgrade or stay on your current version. Choosing to stay sets `minimumVersion`.